The head of engineering at a robotics company tightened Claude Code's permission rules. She wants no developer to begin work on yesterday's saved copy of the policy, or on none.

Fail-closed startup fits. It applies to server-managed settings, the configuration delivered from Anthropic's servers on Teams and Enterprise plans. She adds this key to the managed settings configuration:

```json
{
  "forceRemoteSettingsRefresh": true
}
```

In a session that fetches server-managed settings, the CLI then blocks at startup until settings are freshly fetched, and exits if the fetch fails. A session that doesn't fetch server-managed settings starts without waiting. To stop clients from starting on cached or absent settings, the key belongs in endpoint-managed settings (MDM or `managed-settings.json`).

She should first confirm that network policies allow `api.anthropic.com`. If that endpoint is unreachable, the CLI exits and users cannot start Claude Code. The `claude auth` subcommands are exempt.